Upgrading from Claude Opus 4.8 raises two questions. First, do the current prompts and scaffolding (the supporting code around the model) still fit, given that the new model behaves differently in several ways? They might need updating. Second, are all the guardrails, tools, and instructions still necessary now that the model is more capable? Both questions deserve a review when the target model is Claude Fable 5.